**Q: React app on the Zoom Video SDK for Web. I assume I should unregister SDK listeners on unmount?**

Yes. The Video SDK for Web reference in the partner-built Zoom plugin says to always remove listeners when a component unmounts. Its React pattern registers the handler with `client.on` inside `useEffect`, lists `[client]` as the dependency array, and returns a cleanup function that calls `client.off` with the same event name and the same handler:

```javascript
useEffect(() => {
  const handler = (payload) => { /* ... */ };
  client.on('peer-video-state-change', handler);

  return () => {
    client.off('peer-video-state-change', handler);
  };
}, [client]);
```

Here `client` is the SDK client, and `peer-video-state-change` is the event for another participant's video turning on or off.